`auth` and `agent_token_header`, the MCP server entry fields that send an agent identity token in self-hosted Claude Managed Agents, are missing from the SDK. In SDK code, add either one to the entry as an extra field, or send plain JSON. Some SDK pages (there are pages for Python, TypeScript, Go, Java, PHP and Ruby) show extra fields at the request's top level only. In that case pass all of `mcp_servers` as the extra field, shown here in YAML:

```yaml
mcp_servers:
  - type: url
    name: tickets
    url: https://mcp-gateway.example.com/tickets
    auth:
      type: agent_token
      audience: https://mcp-gateway.example.com
```